**The "Meet your facilitator" slide**

"Meet your facilitator" is a slide in the deck of Claude Academy's AI Fluency for pK-12 Train the Trainer kit. The person leading the session can personalize it, and those changes are saved in that person's browser. The deck that contains the slide is opened from the course lesson called "Deck and facilitator guide".